Find-and-replace seemed like the fastest way to migrate a food-delivery company's internal capacity tool to Claude API version `2026-10-21`. The developer swapped `group_type` and `workspace_id` everywhere, including in the URLs that narrow down lists of rate limits and keys.

Those URL edits have to be undone. The Admin API renames in the `2026-10-21` version concern response fields, and two request inputs with the same names are unchanged:

- The `group_type` query parameter on the rate-limit list endpoints (organization and workspace) keeps its name.
- The `workspace_id` filter on the API key list endpoint keeps its name.

Only the parsing code changes. A rate-limit response now reports `group.type` where it had `group_type`, and an API key carries `scope` where it had `workspace_id`, with different values. The tool therefore filters keys with `workspace_id` and then reads `scope.workspace_id` from each workspace-scoped key it gets back.